**Q: I've built plenty of business cases for sales tools. How does Anthropic suggest breaking down the return from Claude?**

Into three groups: efficiency, expansion and new capabilities. That is how Anthropic's guide "Building an AI-native revenue organization," published September 15, 2026, measures ROI (return on investment) for Claude in a sales organization. Efficiency is therefore one group out of three, with expansion and new capabilities counted alongside it. Measurement also comes up early in the rollout that Anthropic describes, since success metrics and spend visibility are two of the setup decisions the guide says to make before the pilot begins.